The rollout plan for a furniture store's product-description writer has a "rollback" row that reads: swap in a different Azure key, or disconnect it, if something goes wrong. The developer filled it in out of habit.

That row doesn't hold for a customer-managed encryption key (CMEK) in Claude. After a key from Azure Key Vault is attached to a Claude Platform workspace, it stays with that workspace, and neither removing it nor replacing it is possible. Claude Enterprise follows the same rule at the organization level from the moment the key is added. Deleting the key in Azure is no exit either, because Anthropic can't recover the data that a deleted key protects. The plan should treat attaching or adding as a one-way step and name the key that will be kept.